**Knowing when to switch back**

While Claude works through a long task in VS Code, Zanele answers support tickets in her browser. She flips back every few minutes to check, and sometimes finds that Claude has been waiting for her answer the whole time.

The Claude Code VS Code extension can alert her through `claudeCode.systemNotifications`. With it on, her operating system shows a notification when Claude finishes or needs her answer while she is in another window. The default is `false`, so she has to enable it.

Two conditions apply. The extension must be v2.1.354 or later, and the **New Look** setting (`claudeCode.newLook`), which switches the design of the chat panel and sessions list, must be on. Changing New Look requires a window reload. Zanele turns on New Look, runs **Developer: Reload Window**, then searches VS Code's settings for `claudeCode.systemNotifications` and turns it on.